When a Claude answer falls short because Claude does not have a needed piece of information, more reasoning will not fill the gap. Reasoning before a reply helps with multistep problems such as analysis and agent work, but it is not a source of new facts. This is one limit of the Claude API's thinking feature and a reason it cannot be expected to improve all answers.